**A common frame of reference for MCP security proposals**

Individual proposals for the Model Context Protocol (MCP) can refer to one shared picture of where MCP can be attacked. That picture is layered, and it covers auditability, interception and enforcement, runtime behavior, caller governance, and admission and identity. Building this view of MCP attack surfaces and keeping it maintained is the threat modeling work that falls to the MCP Security Interest Group.